**Keeping a local copy of transparency log keys up to date**

Downloading the verifier keys on each run is permitted but not required for the beta Access Transparency transparency log of the Compliance API. A verifier may store the key set and work from that copy. Signing keys can change, so the copy may one day lack the key for a checkpoint signature, which shows up as a `key_hash` (the 4-byte value matching a key to a signature line) that the verifier does not hold. At that point it re-reads `GET /v1/compliance/transparency_log/keys`.